# Decision guide: which Claude Code prompt fits the situation

The Claude Code communications kit supplies prompt templates for Claude Code, Anthropic's AI coding agent. The right template depends on what the developer already has in hand. Bracketed words are placeholders for real files, modules and goals.

| Situation | Prompt |
| --- | --- |
| The code is unfamiliar | "walk me through how [module] works, then tell me where the entry point is" |
| Tests in a known file fail | "the tests in [file] are failing — figure out why and fix it" |
| A stack trace is available | "here's the stack trace — find the root cause, don't just paper over it" |
| Working code needs restructuring | "refactor [module] to [goal] — use plan mode so I can review first" |
| The same routine keeps recurring | "make me a /ship skill that runs tests and lint before commit" |

Choose the walkthrough when the aim is understanding. It asks for an explanation of one module and then for its entry point.

Two prompts cover debugging. The failing-tests version points Claude Code at a file and asks for both diagnosis and fix. The stack-trace version starts from the error output and explicitly asks for the root cause instead of a cover-up.

For a refactor, the safe choice is to request plan mode, so that the developer reviews first. Plan mode is a sensible start for anything that touches multiple files.

When a sequence of steps repeats, ask Claude Code to create a skill. A plain-language request is enough; the example gives the skill a name, `/ship`, and states what it should run and when.